`StartRawRecording()` is the Zoom SDK call that enables raw recording in the Linux example of the Zoom plugin's Raw Recording guide. It is invoked on the controller that the meeting service returns from `GetMeetingRecordingController()`. The code then subscribes to audio and to one user's video:

```cpp
auto recCtl = m_meetingService->GetMeetingRecordingController();
recCtl->StartRawRecording();

GetAudioRawdataHelper()->subscribe(new AudioRawDataDelegate());
GetRawdataRendererHelper()->subscribe(userId, RAW_DATA_TYPE_VIDEO, new VideoRawDataDelegate());
```

`AudioRawDataDelegate` and `VideoRawDataDelegate` are the guide's own subclasses of `IZoomSDKAudioRawDataDelegate` and `IZoomSDKRendererDelegate`, which receive the data.